A fitness app's workout-plan agent runs a script with a Claude API key left by an outside design agency. The quickest fix looks like one edit: set `ANTHROPIC_API_KEY` to the app company's own key.

That swap isn't safe in a `limited` cloud sandbox on Claude Managed Agents (beta). An API key or access token from the session's organization, the one that runs the session, should not replace another organization's key, because the agent's tool settings, approvals and budget do not apply to calls that sandbox code makes with it.

The call itself has to move. If the agent needs the result during the session, a narrow custom tool fits, run by the company's application, which checks its input. The agency's key is then removed. Any of the company's own keys already in the sandbox or a vault should go too, in a separate job that moves their remaining calls out.